The Apollo.io connector for Claude covers pipeline work as well as lead finding. Users can create deals and search deals, log phone calls, and manage tasks. Its Claude marketplace listing groups these actions under the phrase "Keep your pipeline moving." Apollo, the service behind the connector, is described as a B2B sales intelligence and sales engagement platform.